**I assumed the Rust SDK for Claude takes an API key and nothing else. I already use the `ant` CLI on my laptop. Do I still have to make a key?**

An API key was only one of three options. When the Rust SDK for the Claude API entered public beta on December 16, 2026, it could authenticate with an API key, with Workload Identity Federation, or with an `ant` CLI profile. A profile from your `ant` CLI setup was enough to authenticate without a key.

The beta also came with typed requests and responses, streaming, structured outputs, retries, pagination, and OpenTelemetry tracing. Keep in mind that minor releases could include breaking changes until version 1.0.